**Q: My SKILL.md is at 800 lines and growing. Too long?**

Yes. Keep the main `SKILL.md` of a custom Claude skill, the file holding its frontmatter and instructions, under 500 lines. At 800 you have at least 300 lines to trim or relocate.

The place to cut is detailed reference material, which belongs in separate files inside the skill's folder. A brand skill, for instance, can keep its steps in `SKILL.md` and move its writing rules to `references/voice-and-tone.md`, with one line in the steps pointing there:

```markdown
2. For wording, follow `references/voice-and-tone.md`.
```

Claude reads the whole of `SKILL.md` on every load, while it opens a separate file like this one only when a step calls for it.